**Full list of web search error codes? Need to cover every case in a switch statement.**

There are six. In the Claude Messages API, a `web_search_tool_result` block can hold a `web_search_tool_result_error` object as its `content` in place of the results array, and that object's `error_code` is one of these values:

- `invalid_tool_input`
- `unavailable`
- `max_uses_exceeded`
- `too_many_requests`
- `query_too_long`
- `request_too_large`

Keep this list separate from the one for the web fetch tool. The first four codes appear in both, but `query_too_long` and `request_too_large` are not web fetch error codes.